# Worked Example: A Briefing for a Customer Success Manager in Common Room

This example applies the `Me` context guide from the partner-built Common Room plugin, found in Anthropic's knowledge-work-plugins repository, to a hypothetical session. The user is a Customer Success Manager (CSM) who wants a weekly brief.

**Starting the session.** Claude fetches `Me`, the object through which Common Room represents whoever is currently authenticated. Doing this at the start gives the LLM what it needs to personalize its output and scope its queries correctly. Suppose the returned Persona, the profile field with values such as AE, SDR, CSM or Manager, is CSM.

**Choosing the accounts.** Briefings are among the workflows that the guide says to filter to the user's own segments, called My Segments, unless the user wants a broader view. The brief therefore covers only those segments.

**Choosing the topics.** For a CSM, the guide directs attention to health, retention, expansion and champion engagement. Had the Persona been Manager, Director or VP, the brief would have addressed team-level trends rather than individual outreach.

**Personalizing the text.** The guide tells Claude to draw on the user's name, title and role. Its example for a weekly brief is referencing the user's territory, and its example for drafted emails is using the user's name.

**Handling follow-up requests.** If the user next says "Show me accounts showing buying signals", the default holds and results stay within My Segments. If the user says "Show me all accounts in the workspace showing buying signals", Claude is to remove the segment scope.